**Porting a Skill from my laptop to a server app**

*I built an Agent Skill in Claude Code that downloads a file and installs a parser. Next step is our Claude API backend, maybe claude.ai later. Anything to rethink first?*

Both steps need rethinking, because a Skill's runtime environment is set by the product surface it runs on. Claude Code gives Skills full network access and discourages global package installs in favor of local ones. The Claude API gives Skills no network access and no way to install packages during execution, so your download and your parser install would both fail there. On claude.ai, network access may be full, partial or absent, according to user or admin settings. Pick the target surface first and design the Skill to fit its constraints.